**Q: How would a test in CI detect that our prompt has shrunk below Claude's caching threshold?**

A: Inspect the response usage, because nothing fails. The Claude API processes a prompt below the model's minimum length without caching it, even when it is marked with `cache_control`, and returns no error. With a Python SDK `response` from `client.messages.create`, print the usage:

```python
print(response.usage.model_dump_json())
```

When `cache_creation_input_tokens` and `cache_read_input_tokens` are both 0, nothing was cached, and a too-short prompt is the likely cause. Have the test fail on that pair of zeros. In Java and PHP, the fields are `cacheCreationInputTokens` and `cacheReadInputTokens`; C# and Go use `CacheCreationInputTokens` and `CacheReadInputTokens`.